In Anthropic's Small Business plugin, the lead-finder skill tells Claude to derive the ideal-customer profile from the owner's customer data and then ask whether it matches. In the skill's illustrative example, Claude reads 340 customers from QuickBooks, ranks them by value and compares quartiles. It reports that the best customers are commercial property managers with 3 to 15 buildings inside 25 miles who came by referral, and that the worst are residential emergency calls from search ads, then asks, "Does that match?" The skill states the principle directly: "The owner's job is to correct the profile, not to invent it."